**Q: We run the Claude add-ins for Word and Excel through a third-party platform connection instead of Claude accounts. Can Claude still search the web and open pages?**

Search may be available, but fetching pages is not. In the Claude for M365 add-ins (Excel, PowerPoint, Word, and Outlook), these are two separate tools with different requirements. Web search, where Claude runs a query, works with a Claude account sign-in and on certain third-party platform connections, so it depends on which connection you use. Web fetch, where Claude retrieves the page at a given address, runs only with a Claude account sign-in.